**Design note: what changes for deliverables when tool execution moves to a self-hosted sandbox**

*Context.* A pipeline uses Claude Managed Agents (beta) to turn uploaded spreadsheets into summary documents. It currently runs on a cloud environment. The team plans to switch to `config: {type: "self_hosted"}`, under which the agent loop stays on Anthropic's side while `bash`, file operations and code run in a container that the team controls through an outbound-polling worker.

*Current behavior.* On the cloud environment the pipeline relies on the two-way file bridge that the Files API provides. Spreadsheets are uploaded and attached as session resources. The agent writes its summaries to `/mnt/session/outputs/`, the Files API captures them automatically, and the application lists and downloads them after the turn. The agent has the `write` tool enabled for this purpose; `bash` would also let it create the files.

*What stops working.* The directory `/mnt/session/outputs/` does not exist in a self-hosted sandbox, and the worker does not upload deliverables. A collection step built on listing and downloading captured outputs has nothing to collect there.

*Decision.*

1. Choose an output directory under the agent's working directory.
2. Name that directory in the agent's system prompt by its full path, replacing every mention of `/mnt/session/outputs/`.
3. Replace the Files API download step with the team's own code, which gathers the files from that directory.

*Open item.* Mounting of `file` resources also behaves differently on self-hosted sandboxes, so the inbound half of the pipeline needs a separate review before the switch.